**Decision guide: set it in the marketplace entry or in `plugin.json`?**

A Claude Code plugin can be described in two places: its entry in the `plugins` array of the marketplace's `marketplace.json`, and its own manifest, `plugin.json`. The winner differs by field.

| Field | Outcome when both files set it |
| :- | :- |
| `name` | Users type the entry's value before `@` to install |
| `version` | `plugin.json` wins, and `claude plugin validate` warns |
| `defaultEnabled` | The entry wins |
| `displayName`, `description` | Users see the entry's value |

**To control the install id,** edit the entry's `name`. Keep it to letters, digits, `.`, `_`, and `-`, with a letter or digit first, because validation fails other names and Claude Code can't install them.

**To publish a version,** use `plugin.json` if it already has `version`. A second value in the entry is overridden.

**To ship a plugin switched off,** put `"defaultEnabled": false` in the entry. The default is `true`, and the field matters only when the user hasn't set the plugin in `enabledPlugins`.

**To settle who defines components,** such as `commands`, `agents`, `skills`, and `hooks`, use the entry's `strict` boolean. It determines whether `plugin.json` is the definitive source for the plugin's components, and it defaults to `true`.

**To shape the listing,** set `description`, which appears in `/plugin` listings and details, and `displayName`, a human-readable name for the UI. With no `displayName` in either file, users see the plugin's `name`. The entry also offers free-form `category`, free-form `tags` for search, and `relevance`, the signals that tell Claude Code when to suggest the plugin. Your own bookkeeping belongs in the entry's `metadata` object, which Claude Code doesn't read.